Having a Claude API key is not enough to use the command-line route to Claude, because the `ant` CLI still has to be installed on the machine. With the tool in place, a single terminal command carries the model name, the token limit and the user message:

```bash
ant messages create \
  --model claude-opus-5-6 \
  --max-tokens 1000 \
  --message '{role: user, content: "Give me a tip for learning chess."}'
```

The reply from `claude-opus-5-6` is printed as JSON. The subcommand doing this work is `ant messages create`.